**How to set up the ai-governance-legal plugin for the first time**

These steps cover a first run of cold-start-interview, the setup skill of the ai-governance-legal plugin in Anthropic's claude-for-legal repository. Its output is a practice profile, the CLAUDE.md file describing how your team handles AI governance.

1. **Start the skill.** It is meant to run when the practice profile is missing or still holds `[PLACEHOLDER]` markers. Saying "set up ai governance plugin", "onboard me" or "configure ai governance" calls for it too. The command is:

```
/ai-governance-legal:cold-start-interview
```

2. **Confirm or create the company profile.** The skill looks for `~/.claude/plugins/config/claude-for-legal/company-profile.md`, which the legal plugins share. When the file exists, you see a one-line confirmation, and agreeing to it skips the company questions. When it is absent, you answer those questions and the skill saves them following `references/company-profile-template.md`, so the other legal plugins can skip them.

3. **Hand over your seed documents.** These are the existing materials the skill learns from: your AI or acceptable use policy (a URL or a file), a prior impact assessment, key vendor AI agreements, and a model inventory or allowlist/blocklist if you have them. The skill instructs Claude to read everything you provide.

4. **Let it extract your positions.** Claude is told to pull out policy commitments and prohibitions, the structure of your impact assessment, approved and prohibited tool lists, and vendor positions, noting gaps against the positions your team states.

5. **Review the result.** The template at `${CLAUDE_PLUGIN_ROOT}/CLAUDE.md` supplies the section scaffold. The finished profile is written to `~/.claude/plugins/config/claude-for-legal/ai-governance-legal/CLAUDE.md`, with parent directories created as needed. A summary and an offer of a first task follow.